**Example inputs and outputs in prompt generator templates**

The prompt generator in the Anthropic Console, announced on May 20, 2024, has Claude write a prompt template from a description of a task. In some cases Claude also writes example inputs and outputs into the template. These examples give Claude clear direction about the types of answers it thinks the user wants. A user can edit them so that they match the desired output formatting.